**What is the setup-zoom-mcp skill, and where does it come from?**

It is a skill in the partner-built Zoom plugin for Claude, which lives in Anthropic's knowledge-work-plugins repository on GitHub. The file is at `partner-built/zoom-plugin/skills/setup-zoom-mcp/SKILL.md`. A skill in this plugin is a set of written instructions that Claude follows for one kind of job, and this one has a two-part job: decide when Zoom MCP is the right fit, and produce a safe setup plan for Claude. MCP here refers to the Zoom MCP servers that the plugin bundles as connectors. The plugin as a whole helps people plan, build, and debug Zoom integrations, and setup-zoom-mcp handles the MCP question within that work.